**Q: Any proven wording for getting an agent to stop and plan instead of rushing to its next lookup? And where does it go?**

Put the instruction in the system prompt. Anthropic's inventory agent tutorial, which runs a tool loop on `claude-opus-5-6` with adaptive thinking, uses this sentence, shown here in Python:

```python
SYSTEM = (
    "After each tool result, reflect on what it shows and "
    "plan your next step before you act."
)
```

Pass it as `system=SYSTEM` in each `client.messages.create` call on the Claude API, next to `thinking={"type": "adaptive", "display": "summarized"}` and your `tools` list. The prompt asks Claude to reflect before it acts. Don't build logic that requires a thinking block every time, since `claude-opus-5-6` can skip one when the next step is obvious.